Analytics chat, Claude's Enterprise plan feature for asking about organization usage in plain language, opens in three steps:

1. Sign in to your Claude account.
2. Click your name in the lower-left corner and select "Analytics."
3. Click the "Analytics Chat" tab.

Your account needs the same permissions that the rest of the analytics dashboard requires.